**I'm new to Claude Security. A colleague told me the latest version is still a beta and that it scans whenever the code changes. Did I understand that correctly?**

Yes, on both points, as of the Claude changelog entry dated November 23, 2026. At that date the latest version of Claude Security was in public beta, and Anthropic described it as scanning repositories as code changes. The same entry announced that the earlier version of Claude Security had been retired and that most projects in Claude Enterprise organizations had already moved automatically to this latest version.